**Q: If someone in our org messages Anthropic support from claude.ai, is that chat kept anywhere?**

Yes. When Claude Desktop is deployed through the Enterprise Admin Console, any message that one of your administrators or users sends to Anthropic support from claude.ai is stored, and it's stored in two places: by Anthropic and by Anthropic's support vendor. Each conversation is kept.

The stored conversation isn't limited to the message text. It can also carry the sender's name, email address, account ID, and role. Details about your organization, such as its name and its plan, can be part of it too.